Sofia, a freelance developer, joins a project with a to-do list: reuse the server settings that already exist in another MCP client, look over an interactive app that a server provides, run the testing tool in a container, and make it reachable over the network. She is about to improvise each step.

All four tasks have documented recipes for the MCP Inspector, the reference developer tool for testing and debugging MCP servers. The recipes cover importing client configs, reviewing MCP Apps, Docker, and network hosting.

For the app review she wants the web client, since that is where MCP Apps, an official extension, are rendered; it starts with `npx @modelcontextprotocol/inspector`. For Docker, one warning applies: on machines with no keychain, including containers with a mounted volume, secrets are saved to `~/.mcp-inspector/secrets.json`, unencrypted unless she supplies a key. Docker is also part of the Inspector's security threat model.